**`docker build --platform=linux/amd64` for Claude apps gateway**

`docker build --platform=linux/amd64` builds the Claude apps gateway image in Anthropic's AWS example (working, though not a supported production deployment). Put the `linux-x64` glibc binary at `./claude` in the build context first. The platform has to match the ECS task definition, which runs `linux/amd64`.

```bash
docker build --platform=linux/amd64 \
  -t "${ACCOUNT_ID}.dkr.ecr.${AWS_REGION}.amazonaws.com/claude-gateway:<version>" .
```

For Fargate on ARM64 (Graviton), use the `linux-arm64` binary, build `linux/arm64`, and change `cpuArchitecture` to `ARM64`.